**Stop the old tunnel client: outputs that trigger recovery**

**Stop the old tunnel client** is the last step of a Docker Compose connect token switch for a Claude Enterprise MCP tunnel. Its command checks the log of the second client (`$NEW`) and removes the original (`$OLD`) only after the second has authenticated.

```bash
sleep 5; docker logs "${NEW:?}" 2>&1 | grep "at capacity" ||
  { docker logs "$NEW" 2>&1 | grep "relay authenticated" && docker stop "$OLD" && docker rm "$OLD"; }
```

`relay authenticated` means continue, and a first empty result means run the command once more. A second empty result, or `at capacity`, starts recovery: stay in the same shell and remove the second tunnel client.